Some entries in the gap tracker of Anthropic's Regulatory Counsel plugin never trigger an automatic reminder. They come back up when someone reviews the tracker or when an NPRM for the same regulation is logged. The entries handled this way describe pre-rule matters that carry no compliance obligation today, and the regulatory-legal gap-surfacer skill labels them with the type `watch`.